The compliance-check skill in Anthropic's Legal Productivity Plugin describes a six-step process for responding to a data subject request. First, gather all of the requester's personal data across systems. Second, apply any exemptions and document the basis. Third, prepare a response that fulfills the request or explains why it cannot be fulfilled in whole or part. Fourth, if denying in whole or part, cite the specific legal basis. Fifth, inform the requester of their right to lodge a complaint with the supervisory authority. Sixth, document the response and retain records of the request and response.